The `Sponsor` header of a Model Context Protocol (MCP) Specification Enhancement Proposal (SEP) names the person who acts on behalf of the sponsoring group, which is a working group or the Core Maintainers. Once that group has agreed to sponsor the SEP, the pull request is marked ready for review and the named person sets the status to `draft`. Review at this stage takes place in PR comments.